**Which Claude tools can load a customer's token from a file?**

*I'm new to this. Some of our sandboxes run Claude Code and others run the Claude Agent SDK. Can both take a Linked billing customer's access token from disk?*

Yes. Claude Code, the Claude Agent SDK, and the Anthropic SDK can all read the token from a credentials file in a configuration profile. Two environment variables lead the client there. `ANTHROPIC_CONFIG_DIR` names the configuration directory, and `ANTHROPIC_PROFILE` names the profile:

```bash
export ANTHROPIC_CONFIG_DIR=/sandbox/config
export ANTHROPIC_PROFILE=customer
```

In this example the directory holds `configs/customer.json` and `credentials/customer.json`. Unset every other credential in the sandbox, since each can take precedence over the profile. Linked billing belongs to Claude Platform OAuth, which is in beta, so behavior can change.